Checking their own work, taking on more complex projects and staying focused on long-term goals are behaviors that Anthropic's Jane Street case study attributes to the trading firm's AI agents. The case study pairs this with the judgment to pursue reasonable strategies and produce thoughtful work. That judgment is what distinguishes Claude Fable in Jane Street's view, and the name given to it is "research taste."